"Turn inspiration into design plans" is a Claude Academy use case for Claude. It is listed as a personal task that takes 15 minutes. Its goal is to take the design inspirations a person has saved and turn them into a personalized, cost-effective renovation plan with a balanced investment strategy. The worked example in the use case is a kitchen renovation.